**Our setup script calls `claude plugin install` on every run. Will it fail the second time because the plugin is already there?**

It won't fail on that account. When the plugin is already installed at the target scope, the Claude Code shell command

```shell
claude plugin install <name>@<marketplace>
```

prints this line and exits 0:

```text
Plugin "<name>@<marketplace>" is already installed (scope: user)
```

A script that checks exit codes sees success. The repeat run can also repair something: if the plugin's cache directory has gone missing, the same command downloads the plugin again. This differs from typing `/plugin install` in a session, which refuses a plugin already installed at user scope or by managed settings.